**Value and misuse compared: how KPMG's Todd Lohr weighs AI capability**

More capable AI offers more value and more potential for misuse. Todd Lohr, KPMG US Vice Chair and Head of Client Technology & Innovation, addressed both sides in an interview that Anthropic published on November 23, 2026.

**The value side.** Lohr's example was ambient listening in healthcare, an emerging capability that can generate clinician notes directly from patient conversations. Physicians had told KPMG that this type of tool could give them back hours each day. He added that "clinicians remain firmly in the loop."

**The risk side.** The same technology, he warned, can create security and safety challenges, and some people will use it for nefarious reasons. He wanted the industry to look honestly at how AI is being used and to create a responsible, safe, and secure framework for deploying it.

**KPMG's response inside the firm.** Lohr called KPMG's Trusted AI framework foundational to how the firm innovates. It includes rigorous testing, ongoing monitoring, human oversight, and independent assurance, meant to help keep AI systems transparent, reliable, and aligned to their intended purpose. KPMG was also applying AI to defense: it was using Claude Mythos to identify system vulnerabilities and cyber AI more broadly to defend against them, with heavy investment alongside partners like Anthropic.

**KPMG's response toward vendors.** Lohr rejected the idea of choosing one side. "We’re not going to make a trade-off between AI capability and trust. We expect both," he said. In his reasoning, safeguards grow in importance as models grow more capable, and strong guardrails give organizations the confidence to put powerful AI to work at scale. Every KPMG vendor is expected to treat safety, security, safeguards around AI use, and alignment with KPMG's Trusted AI beliefs and programs as central to the working relationship.